**I finished writing a skill by following the skill-creator guide. How am I supposed to hand it over to the person who asked for it?**

Package it as a zip file. The skill-creator guide, which Anthropic's `anthropics/claude-plugins-official` repository keeps as `references/skill-creator-original.md` inside the skill-development skill of the plugin-dev plugin, covers this in Step 5 of its skill creation process, titled "Packaging a Skill". A skill here is a folder holding a required SKILL.md file and optional bundled resources. Once the skill is ready, the guide says, it should be packaged into a distributable zip file, and that file is what gets shared with the user.